**A ceiling on connected servers**

Yuki is a platform engineer whose company has built 26 MCP servers, one for each internal system. Her first draft attaches every one of them to each Claude request, and she wants to measure such a request before sending it.

The beta `POST /v1/messages/count_tokens` endpoint of the Claude API counts a Message's tokens without creating it, and it has a parameter for these connections. `mcp_servers` lists the MCP servers to be used in the request. It is an optional array of `BetaRequestMCPServerURLDefinition` items with `maxItems: 20`.

Her list of 26 is over that limit, so she cannot pass it whole. Yuki changes her code to choose the servers relevant to each task and to cap the `mcp_servers` array at 20 entries.